**The same script manages webhooks in one of our Claude API organizations and gets a 404 in the other. How can identical requests differ?**

Some `404` responses from `/v1/organizations/webhooks` describe the organization and have nothing to do with the request. You get one when Anthropic hasn't turned on organization webhooks (a beta feature) for that organization, and also when the organization has HIPAA readiness enabled.

Access follows the first case that fits:

1. With HIPAA readiness enabled, the organization can't use organization webhooks.
2. An organization that can use customer-managed encryption keys already has them.
3. Any other organization, including one with only customer-owned storage, requests access through its Anthropic account team.

Compare the two organizations against this list before you change the script.